No details that identify a student belong in the conversation when an educator has AI question them about their work. The questions should cover five topics: the educator's role, students, constraints, goals and the values they want guiding their AI use. To set this up, the educator explains that the aim is a context document for future collaborations with AI and supplies their earlier values notes. This informal interview is step 2 of the context document exercise in AI Fluency for K-12 Educators on Claude Academy.